A backend developer, Fatima, is writing a data class for group records pulled from the Claude API. Out of habit she declares the identifier as an integer, as she does for rows in her own database.

The Get Compliance Group endpoint, `GET /v1/compliance/groups/{group_id}`, returns something else. In its response, `id` is a string: the group identifier in the form of a tagged ID. An excerpt of a response shows the format:

```json
{
  "id": "rbac_group_012rppKaSVsmTo6NqRDXQXNF",
  "name": "Engineering Team"
}
```

Fatima changes the type to a string and stores the whole value, including the leading `rbac_group_`. The endpoint's `group_id` path parameter is likewise a string holding the group's tagged ID, so the stored value is in the form she needs when she requests that group again.